When picking Claude models for an application that should retry refusals from the SDK, check each ID against the supported set. The single Haiku option is `claude-haiku-5-5`. Sonnet has `claude-sonnet-5-6` and `claude-sonnet-5-5`. Opus offers `claude-opus-5-6`, `claude-opus-5-5` and `claude-opus-5`. For Mythos the IDs are `claude-mythos-5-2`, `claude-mythos-5-1` and `claude-mythos-5`, and for Fable they are `claude-fable-5-2`, `claude-fable-5-1` and `claude-fable-5`. These twelve are the models supported by client-side fallback, which is middleware in beta.